**Can I get token counts per model after a fallback?**

*We track usage by model, and I assumed one request with the Claude API's server-side fallback beta gives one usage row per model tried. Safe to build on?*

The breakdown exists in `usage.iterations`, but the one-row assumption fails. An attempt that runs server tools has more than one entry, so total the entries by their `model` value.

Each entry carries `type`, `model`, `input_tokens`, `output_tokens`, `cache_read_input_tokens` and `cache_creation_input_tokens`. This one describes a declined attempt:

```json
{
  "type": "message",
  "model": "claude-fable-5",
  "input_tokens": 535,
  "output_tokens": 0,
  "cache_read_input_tokens": 0,
  "cache_creation_input_tokens": 0
}
```

When a fallback model answers, the `message` entries for the declining models come first and the `fallback_message` entry follows.